# Architecture decision record: who owns each web tool setting

**Context.** Our market-report pipeline runs as a multiagent session in Claude Managed Agents. A coordinator calls two roster agents, one per region, and both use `web_search` and `web_fetch`.

**Decision 1: the domain lists we expect to change go on the coordinator.** A tools update on an idle session alters the coordinator's `allowed_domains` or `blocked_domains`, and each thread is bound by the new values starting with its next turn. A roster agent's own lists are fixed at what was defined when the session was created, so a list placed there could not be adjusted that way.

**Decision 2: location goes on each regional agent, and the content cap on the coordinator.** `user_location` and `max_content_tokens` are picked, not merged: the agent's own value first, then its caller's, then the coordinator's. One regional agent carries:

```json
{
  "type": "web_search",
  "name": "web_search",
  "enabled": true,
  "user_location": { "type": "approximate", "country": "US", "timezone": "America/Los_Angeles" }
}
```

Neither regional agent sets `max_content_tokens` on `web_fetch`, so the coordinator's value reaches both. A `{"type": "self"}` roster entry, if we add one, follows the coordinator.

**Decision 3: repairs are applied twice.** When a session emits `session.error` and goes `idle` because a web tool setting is no longer valid, the operator fixes it with a session tools update, updates the agent so that new sessions receive the correction, and then sends a new `user.message`.

**Decision 4: grading does not depend on web lookups.** The outcome grader runs without the web tools, whatever the agents are allowed to reach, so we do not expect it to search or to fetch a URL.